Turning Claude Tag off by default affects Slack channels that are already in use: the steps turn Claude off in them. For that reason, turn Claude on in the approved channels first, by setting each one up with `enabled` set to `true` through the Claude Tag API. That API is in beta and available to Claude Enterprise organizations only.